# Questions about hooks and PowerShell in Claude Code

Claude Code has two tools for shell commands: Bash, and the PowerShell tool, a preview feature that lets Claude run PowerShell natively. These questions come up for people who write hooks and manage session state around them.

**My hook inspects shell commands. What should it match?**
Use the matcher `Bash|PowerShell`. A hook matcher takes exact tool names, and naming both makes the hook cover commands from either shell tool.

**Can the hook itself be written in PowerShell?**
Yes. Add this field to the individual command hook:

```json
"shell": "powershell"
```

**Must the PowerShell tool be enabled for that?**
No. Hooks spawn PowerShell directly, so the field takes effect whatever `CLAUDE_CODE_USE_POWERSHELL_TOOL`, the variable that switches the tool on or off, is set to.

**Do variables saved by a hook reach Claude's PowerShell commands?**
On Claude Code v2.1.296 or later, PowerShell commands receive the variables that hooks persist through `CLAUDE_ENV_FILE`. Certain conditions apply, so test that a variable arrives before relying on it.

**Which directory will the next command start from?**
With default settings, Claude Code resets to the project directory when a foreground PowerShell command in the main session finishes outside your working directories. If you want the reset to happen after each command, set `CLAUDE_BASH_MAINTAIN_PROJECT_WORKING_DIR=1`.